`/context all` is a command to run when Claude Code isn't following your CLAUDE.md instructions. Its output includes a **Memory files** list, where you can verify the CLAUDE.md and CLAUDE.local.md files that should load at launch. If one of those files is absent from the list, Claude can't see it. Confirm as well that the CLAUDE.md sits in a location that gets loaded for your session; `/memory` opens the files for editing.